**Share and email addresses of non-members**

**Share** for Claude plugins, on Team and Enterprise plans, accepts an email address as a way to add a person. Because sharing reaches only members of your organization, entering the address of someone who isn't a member yet causes that person to be invited to join your organization first. This happens only where your organization lets members send invitations. For a person in another organization or on a personal plan, send the plugin file instead.